# How to test skills from your MCP server

These steps check that an MCP server using the Skills extension delivers its skills to Claude, first in Claude Code and then in a Claude chat. Claude Code needs v2.1.331 or later, in a supported setup, to load skills from a server that you add yourself.

**1. Register the server.** In a terminal, run the following, replacing the URL with your server's own. The name `docs` is how Claude Code will refer to the server.

```bash
claude mcp add --transport http docs https://mcp.example.com/mcp
claude --debug=mcp
```

**2. Inspect the list.** Enter `/mcp` at the Claude Code prompt and select **docs**. You should see **Protocol** 2026-07-28 and **View skills**. If an entry from your skill list was dropped, the debug log names it.

**3. Load one skill.** Enter `/docs:<skill>`, putting the skill's name in place of `<skill>`. When a check fails, the message names the size, the checksum (the entry's `digest`), or the header (the frontmatter).

**4. Pick up your changes.** After every fix or edit, restart your server. Then enter `/mcp`, select **docs**, and select **Reconnect**.

**5. Repeat the test as a connector.** Add the server as a custom connector, start a new chat that loads skills, and ask Claude to use the skill. If Claude asks for permission, allow the skill. Your server then receives a `skills/get` request, which a connector needs for each load. Chats load connector skills on Pro, Max, Ultra, Team, and Enterprise plans. On Team and Enterprise, the organization must turn skills on first.